**Design note: what keeps running when Claude Code loses Remote Control**

With Remote Control, Claude Code runs on your machine while claude.ai/code or the Claude mobile app acts as a window into the session. Losing the window doesn't always end the work. Two situations show where the line falls.

*Policy revoked mid-session.* "Remote Control was turned off by your organization's policy" means the organization stopped allowing the feature while a session was connected, and Claude Code disconnected it.

| Started with | Result |
|---|---|
| `/remote-control`, `claude --remote-control`, or auto-connect at session start | The session keeps running without Remote Control and is archived at claude.ai. |
| `claude remote-control` | The server stops, archives the sessions it was serving, and exits. |

Either kind of session remains findable in your archived sessions at claude.ai/code.

*Failed reconnection on resume.* A conversation records its Remote Control session, and `claude --resume` or `claude --continue` reconnects to it. Claude Code separates an uncertain failure from a definite one.

- **Uncertain:** a possibly temporary problem, such as a network interruption or server error, leaves Claude Code unable to confirm that the remote session exists. It shows `Couldn't reconnect to your Remote Control session. Retry, or start a fresh session without --resume.` The local session continues without Remote Control. Retry with `/remote-control`, or create a new Remote Control session by starting one with `claude --remote-control`.
- **Definite:** the server reports that the previous session is gone. The "Couldn't reconnect" message isn't shown. Claude Code starts a replacement session or displays `Previous session is unavailable — run /remote-control to start a new one`.